Redemption of a fallback credit token and a nonzero credit are separate things. Fallback credit, in beta on Claude Platform, bills previously cached tokens at the fallback model's cache read price when a refused request is retried there. The token can be redeemed and the credited amount can still be zero. One case is a fallback model whose cache already holds the prompt. Cost tracking should not assume that every redeemed token produced a saving.